Hannah, an engineering manager, has Claude summarize overnight repository changes at 9:00 each morning. Some days the run begins several minutes late, which cuts into her preparation for a meeting.

The summary comes from a Claude Code cloud scheduled task with a schedule trigger, in research preview on Pro, Max, Ultra, Team and Enterprise plans. A schedule trigger runs the task on a recurring cadence or once at a specific future time. On the web, she picks a preset frequency such as hourly, daily or weekly in the creation or edit dialog and enters the time in her local time zone.

The delay has a known cause: a run scheduled exactly on the hour, such as 9:00, can start several minutes late. Choosing a few minutes past the hour, for example 9:07, makes it start close to the scheduled time, so Hannah edits the time accordingly.